**Q: Order of sections in the proposal-builder review?**

In Anthropic's Small Business plugin, the proposal-builder skill's output template lays out the owner's review this way:

```
## Proposal — <customer>, <job in four words>

**<total>** · <one line on how it was priced>

Based on: <the comparables used, with dates and amounts>

### Open assumptions

- <assumption> — <what happens if it's wrong, in dollars>

### Worth knowing before you send

- <risk, in plain terms>

<DOCX and PDF attached.>

<Send question.>
```

A heading names the customer and the job, and the bold total follows with a single line on pricing. Comparables, meaning the past jobs used to set the price, come next with their dates and amounts. Assumptions and risks each get a section, then the DOCX and PDF are attached, and a send question closes the message.